A grants officer learned early how to describe a task to Claude and how to hand over the right files. Now he uses it for long funding analyses, and a new worry has replaced the old ones: he can't always tell whether the answer is right.

Anthropic's Education Report "How people check Claude's work" has a name for what he is missing: discernment, which concerns the accuracy and relevance of AI's outputs. The report calls it one of the most critical aspects of AI fluency. It notes that the question "how do I know if Claude is right?" surfaces as Claude is used for bigger and more complex tasks, which is the stage the grants officer has reached. Discernment is also harder to study directly, because it can happen outside the AI tool. Anthropic asked 129 Claude Academy participants to describe it.